# Decision Guide: Will Configuration Unlock This in the Claude Code GitHub Action?

When `anthropics/claude-code-action` doesn't do what you asked, find out where the limit comes from. Some limits give way to a setting, and others mean doing the job yourself.

**You want Claude to look at CI results.** Configure it. Add `actions: read` to the workflow's `permissions`, next to `contents: write`, `pull-requests: write` and `issues: write`, then set the action's input:

```yaml
- uses: anthropics/claude-code-action@v1
  with:
    additional_permissions: |
      actions: read
```

Workflow runs, job logs and test results on the PR where Claude is tagged then become available for analyzing failures and debugging workflow issues.

**You want a rebase.** Do it yourself. A tool grant such as `--allowedTools "Bash(git rebase:*)"` changes nothing, because the restriction is enforced in Claude's system prompt for the action. According to the action's FAQ, Claude declines anyway and explains the limitation. Rebase locally, or use the Claude Code CLI outside the action, and push the outcome.

**You want a merge, a force push or a push to another branch.** These are outside the action's scope too. Claude only creates and pushes commits, performs no destructive git operations, and is configured to push solely to the branch where it was invoked, meaning its own branch or the PR branch.

**You want a workflow file edited.** This change is also yours to make. The GitHub App for Claude lacks workflow write access for security reasons, which prevents modifications to CI/CD configurations that could have unintended consequences. The FAQ notes that this may be reconsidered in the future.